Claude Sonnet 4.5 is a model that Anthropic has retired on the Claude API. The Claude changelog entry that records this is dated Nov 30, 2026, carries the label Deprecated, and is titled "Claude Sonnet 4.5 is now retired". The practical effect of the retirement is that a request sent to Claude Sonnet 4.5 through the Claude API now returns an error.